A museum curator keeps his requests to Claude deliberately brief. He dislikes bosses who hover, and he feels that adding detail would be the same kind of meddling. His exhibit label drafts, however, rarely match what he pictured.

Being specific with Claude is about setting up the conditions for success rather than micromanaging the model. Like any tool, Claude works better with clear instructions about two things: what is wanted and how to get there. Quality guidelines, a list of qualities the output should have, cover the first. Process steps, specific steps for Claude to follow, cover the second.

For a label, the curator could say what he wants: under 80 words, with the object's date and maker included. He could then say how to get there: brainstorm three angles on the object, pick the most interesting one, and write the label from it.